**The `slack_parent_channel` source**

`slack_parent_channel` appears under `sources.guest_policy`, `sources.instructions` and `sources.model` in `anthropic_beta_claude_tag_slack_workspace`, the resource that the Anthropic Terraform provider (public beta) uses for a connected Slack workspace. It holds a single read-only string, `slack_channel_id`. Here the attribute is the parent channel's identifier, and its value starts with `slch_`.

```text
sources.guest_policy.slack_parent_channel.slack_channel_id
sources.instructions.slack_parent_channel.slack_channel_id
sources.model.slack_parent_channel.slack_channel_id
```